Marta has inherited a TypeScript agent from a developer who left the company. She is about to have it checked automatically, but first she wants to know exactly which parts will be inspected so that she can plan what to read herself.

The application uses the Claude Agent SDK, so the verification agents of the Agent SDK Dev plugin apply. These agents check seven things: SDK installation, environment setup, correct usage patterns, type safety, import structures, error handling and documentation. The type safety check is listed for TypeScript, which is the language of Marta's project; the plugin also supports Python applications. She starts the checks by asking Claude to "Verify my Agent SDK application" and receives a detailed report with recommendations.